A single crypto transaction on Tres Finance can draw its accounts from several ERP rules at once: an asset rule may supply `inventory_account`, a tag rule `income_account` and a wallet rule `fee_account`. Matches are accumulated, so each field can come from a different rule. If two matching rules target one field, the rule with more conditions wins over the broader one. That is how the ERP rule engine works according to `tres-erp-rule-suggestions`, a skill in the TRES Finance plugin for Claude Code.